**Questions and answers on planning a Skills project**

These answers follow the Claude Skills Cookbook, Anthropic's guide in anthropics/claude-cookbooks to Skills, which are packages of instructions, code and resources that Claude loads for specific tasks.

*What kinds of work does the cookbook have in mind?*
It names three areas. Document automation includes branded presentation generation, cross-format conversion and compiling reports from multiple sources. Financial reporting includes investment performance dashboards, budget variance analysis and automated quarterly reports. Data analysis includes pivot tables, statistical analysis and visualization, and Excel analytics with complex formulas.

*What is the minimum for a skill of my own?*
A folder with a `SKILL.md` file of instructions for Claude. You may add `scripts/` for Python or JS code and `resources/` for templates and data, but neither is required. Notebook 3 (`03_skills_custom_development.ipynb`) teaches more about custom skills.

*Can several skills or files be handled together?*
Yes. Among its performance tips, the cookbook recommends combining multiple skills for complex workflows and processing multiple files within a single conversation. Its other two tips are to reuse loaded skills by means of container IDs and to use progressive disclosure, by which Skills load in stages so that fewer tokens are spent.

*Can I leave generated files on Anthropic's servers?*
Storage there is temporary. Download the files with the Files API and save them to your local `outputs/` directory.

*Does downloading need another credential?*
It does not. The API key that you use for the Messages API also serves for the Files API.